A bioinformatics student named Oona inherited a project folder on the lab's Linux server. When she undoes some changes with `/rewind` in Claude Code, it warns `Restored the code, but skipped 2 files`. She suspects that some files in the folder are only pointers to files elsewhere, but she can't tell by looking.

Links are one reason that a `/rewind` code restore skips a tracked path and leaves it untouched. On macOS or Linux, two commands check for them:

```bash
find . -type l
find . -type f -links +1
```

The first lists symlinks, and the second lists hard-linked files. Oona compares the output with the skipped paths. For a link she created, she asks Claude to reverse its edits or edits the file herself. For a link she didn't create, she inspects the path before trusting its contents.